# How to Compact a Conversation with `BetaSummarizeCompaction` in the Claude Beta Messages API

`BetaSummarizeCompaction` is the beta Messages API type for compacting an entire conversation into a signed `compaction` block. These steps apply to requests sent to `POST /v1/messages`.

1. **Choose the moment yourself.** The type offers no trigger to configure and no pause flag to set. Compaction happens on the request that sends the parameter.

2. **Decide who supplies the summarization prompt.** By default the server uses its own prompt. To use another one, provide `instructions`; they replace the server's prompt, and they do so for that request. An `instructions` value that is empty, or made up only of whitespace, is treated as if it were absent, which leaves the server's prompt in effect.

3. **Expect the block and nothing else.** The signed `compaction` block is returned alone. Nothing is sampled after it, so the response holds no new conversational turn.

4. **Rebuild the history.** In a later request, send the `compaction` block back first in `messages`, standing in for the messages it summarizes. Those original messages are dropped from the list.

5. **Continue the conversation.** The API's message type, `BetaMessageParam`, is a union of three alternatives: `BetaUserMessageParam`, `BetaAssistantMessageParam` and `BetaSystemMessageParam`. New messages go after the block, which keeps the first position.

A developer who sees the server's prompt applied despite passing `instructions` should check whether the value was blank, for example `""` or `"   "`.